`--set` values and values files have to be repeated each time you run `helm upgrade cma-server` for self-hosted Claude Managed Agents on Kubernetes. Helm can drop any of them that the command omits. Append the complete set that your servers use now, and not only the file you just edited, to this command, run from the installed release's archive:

```bash
helm upgrade cma-server kubernetes/server/chart --namespace cma-server --wait
```